**Returning tool output does not refill the allowance**

After the opening prompt in Anthropic's repository audit illustration, the client makes two more calls, each repeating the conversation and adding one tool result. Neither call gets a fresh 100,000 tokens. The second picks up at about 95,000 and finishes near 88,200, and the third continues down to about 81,000. All three requests form one agentic turn, the unit covered by `task_budget`. This advisory allowance is a Claude API beta feature that requires `task-budgets-2026-03-13`.